**Q: To be safe I ignore every tool call that shows up in history after a reconnect and act only on live events. Good policy for Claude Managed Agents (beta)?**

That goes too far. The SSE stream does not replay events emitted while you were disconnected, so a call made during the gap reaches you through the history (`GET /v1/sessions/{id}/events`). Ignoring it leaves the call unanswered, for instance a custom tool call that needs your `user.custom_tool_result`.

Sort the calls in the history instead. Do not start a call that already has a result, and do not start one that your own record shows you started. Answer all the rest. The second test depends on your client keeping track of the calls it starts. Async tools have their own reconnection guidance to follow if your session uses them.